**`context_management()` on the Rust beta `MessageCreateParams`**

`context_management()` is the setter that carries the compaction edit in the Claude API Rust SDK. Compaction is a beta feature, so the setter belongs to the `MessageCreateParams` in `anthropic::types::beta::messages`, not the one in `types::messages`. Setting this field does not add the beta header, so pair it with `.add_beta("compact-2026-01-12")` and send the request through `client.beta().messages()`.

```rust
use anthropic::types::beta::messages::{
    BetaCompact20260112Edit, BetaContextManagementConfig, BetaMessageParam, MessageCreateParams,
};

let params = MessageCreateParams::new("claude-opus-5-6", [BetaMessageParam::user("Plan my week")], 16000)
    .add_beta("compact-2026-01-12")
    .context_management(BetaContextManagementConfig::new().add_edit(BetaCompact20260112Edit::new()));
let message = client.beta().messages().create(&params).await?;
```